**Q: We're moving a workload from the first-party Claude API to Amazon Bedrock. I assumed the 1.1x price for US-only inference follows Claude everywhere. Does it?**

**A:** It doesn't follow you to Bedrock. Amazon Bedrock and Claude Models on Google Cloud (Google managed) are partner-operated and have their own regional pricing. On those two, the endpoint URL or inference profile determines the region, and `inference_geo` is not applicable.

The 1.1x multiplier, charged for `inference_geo: "us"` on Claude 4.6 and later models, applies on:

- the first-party Claude API
- Claude Platform on AWS
- Claude Models on Google Cloud (Anthropic managed)

Claude in Microsoft Foundry has the same 1.1x multiplier for deployments hosted on Azure that use the US Data Zone Standard deployment type, although the `inference_geo` parameter isn't applicable there.